To see what configuration changes about Claude Code, one task can be run in a stock setup and again in a tuned setup, and the two runs compared. A workshop at Code with Claude is built around that exercise. The tuned setup comes from the participants' own work on a real repository, where they add project context files, custom commands, hooks and subagents, following the way Anthropic configures a repository internally. The stock-versus-tuned run comes after that configuration step. This workshop is titled "How we Claude Code".